`ant profile set` and `ant auth login` together move a profile of the Claude Platform `ant` CLI to a new workspace. A profile is the named record that stores a sign-in. First, set `workspace_id` to record the target. Then sign in again under the same profile, which mints a token for that workspace.

```bash
ant profile set workspace_id wrkspc_01... --profile other-ws
ant auth login --profile other-ws
```

The second step is required because the first doesn't rebind credentials already issued.